**I want to fan out over 30 source files in parallel with the same analyzer subagent. Doesn't the 20-agent limit block that?**

The limit of 20 counts unique agents in a list, not running copies. In Claude Managed Agents (beta), your analyzer takes one slot in `subagents.predefined_agents`, and the lead agent can call multiple copies of it. What bounds those copies is the session's thread limit, since each agent runs in its own session thread, so check your fan-out against that limit.

The cap also applies to each list separately. `subagents.predefined_agents` can hold up to 20 unique agents, and `workflows.predefined_agents`, the list of saved agents that a background workflow can use, can hold up to 20 of its own.